**Surely the priciest model has the freshest knowledge?** *I picked Claude Fable 5.2 over Claude Sonnet 5.6 on that assumption.*

Price doesn't track recency here. The figure to compare is the reliable knowledge cutoff, the date through which a model's knowledge is most extensive and reliable.

Claude Fable 5.2 has a reliable knowledge cutoff of June 2026, the same as Claude Haiku 5.5. Claude Opus 5.6 and Claude Sonnet 5.6 both reach October 2026. If recent knowledge was your deciding factor, Claude Sonnet 5.6 has a cutoff four months later than Claude Fable 5.2, and so does Claude Opus 5.6.